**When the `ant-did` identifier is sent to Anthropic**

The `ant-did` identifier is the random value that Claude Desktop on third-party (3P) generates for a device and OS user account. It reaches Anthropic in three ways. While essential or non-essential telemetry is on, the app sends it together with an organization ID. On macOS and Windows, update checks send it until auto-updates are turned off. In Enterprise Admin Console deployments, usage analytics reports carry it as well.